No database has to be set up for the command-line chatbot in Claude Academy's course "Building with the Claude API", because its documents are kept in memory to keep the project simple. The collection holds `document.pdf`, `spreadsheet.xlsx`, `report.txt` and `spec.md`. Reading those documents and changing them are the two operations the chatbot needs, and each gets its own tool. Both tools, the reader and the updater, are provided by the project's custom Model Context Protocol (MCP) server once the learner has built them.